**Q: I keep seeing "Interest Group" and "Working Group" in MCP conversations. Are those two names for the same thing? I have a problem I'd like MCP to address but no solution yet.**

They are two different structures, and together they organize collaboration and contributions in the Model Context Protocol (MCP) project.

Interest Groups identify and articulate problems that MCP should address, and they do so through open discussions. Working Groups develop concrete solutions by producing deliverables, such as implementations or Specification Enhancement Proposals (SEPs), which are the format for proposed changes to the MCP specification.

Since you have a problem to describe and no solution yet, an Interest Group fits your situation. MCP's Working and Interest Groups documentation explains how to create, participate in and facilitate both kinds of group.